**The trailing underscore when Ruby code sends a session event**

A developer writing Ruby that sends an event to a Claude API session might expect the method name to end at the word "send". In the Anthropic Ruby SDK it has one more character, a trailing underscore. The method lives under the client's `beta` namespace, and the complete path is `client.beta.sessions.events.send_`. It is the call to place in an OpenTelemetry span like this one when the event should be traced under the application's own span:

```ruby
tracer.in_span("summarize_issues") do
  # send the session event with client.beta.sessions.events.send_
end
```